A platform engineer at a retailer reaches Claude through Claude Platform on AWS. He has inherited a snippet that removes Managed Agents sessions by calling `api.anthropic.com`, and he needs the address and headers that match his company's setup.

On Claude Platform on AWS, the beta Delete Session call is a `DELETE` request to a host that includes the AWS region, sent with the version, beta and workspace headers:

```bash
curl https://aws-external-anthropic.$AWS_REGION.api.aws/v1/sessions/$SESSION_ID \
    -X DELETE \
    -H 'anthropic-version: 2026-10-21' \
    -H 'anthropic-beta: managed-agents-2026-04-01' \
    --aws-sigv4 "aws:amz:$AWS_REGION:aws-external-anthropic" \
    --user "$AWS_ACCESS_KEY_ID:$AWS_SECRET_ACCESS_KEY" \
    -H "x-amz-security-token: $AWS_SESSION_TOKEN" \
    -H "anthropic-workspace-id: $ANTHROPIC_AWS_WORKSPACE_ID"
```

The path `/v1/sessions/$SESSION_ID` stays the same as in his old snippet. What changes is the host, the AWS request signing, and the added `anthropic-workspace-id` header, which carries `$ANTHROPIC_AWS_WORKSPACE_ID`. The session named in the URL is deleted permanently.